An operations lead at a brokerage is writing a short guide for new dispatchers who will vet trucking companies in Claude. She wants the guide to name exactly what the installed plugin can call, so that nobody expects an action it lacks.

The FlitIQ — FMCSA Carrier Intelligence plugin, an MCP plugin in the Claude marketplace, provides seven tools:

```
flitiq_search_carrier
flitiq_get_safety
flitiq_get_insurance
flitiq_get_inspections
flitiq_get_crashes
flitiq_get_authority
flitiq_save_carrier
```

One tool is named for searching, five begin with `flitiq_get_` and are named for safety, insurance, inspections, crashes and authority, and one is named for saving a carrier. None of the seven performs a bulk export or lists all carriers, because the plugin supports per-carrier lookups only. Her guide should also note that using these tools requires a FlitIQ Pro or Team subscription.